**Identifying a memory store's IAM user creator across a rename**

A rename gives an IAM user a different ARN while its unique ID stays as it was. That matters when reading which IAM user created an Amazon Bedrock memory store, a named container for agent memories. The Anthropic Terraform provider (public beta) reports both values: the unique ID as `iam_user_id`, and the ARN as it stood when the request was made as `arn`. Both read-only Strings are found in `created_by.iam_user_actor` of the `anthropic_beta_bedrock_memory_store` data source.